**We sign in to everything with Microsoft Entra. As far as I know, the Anthropic Python SDK only takes API keys on Foundry. Is that right?**

That isn't the case. `AnthropicFoundry`, the Python SDK's Foundry client, can use Azure AD (Microsoft Entra) authentication instead of an API key, for enhanced security. Give the constructor a token provider through the `azure_ad_token_provider` argument, and keep `resource` for the name of your Foundry resource:

```python
from anthropic import AnthropicFoundry
from azure.identity import DefaultAzureCredential
from azure.identity import get_bearer_token_provider

token_provider = get_bearer_token_provider(
    DefaultAzureCredential(),
    "https://ai.azure.com/.default"
)

client = AnthropicFoundry(
    azure_ad_token_provider=token_provider,
    resource="my-resource",
)
```

No `api_key` is passed in this setup. Requests then go through `client.messages.create(...)` just as they do with a key-based client.